`message.stop_reason` goes through four tests, in a fixed order, after each turn of a streaming beta tool runner in the Claude TypeScript SDK. The first two end the loop quietly, and the last two throw `TruncatedToolInput`, an error class that the application defines. A turn that triggers none of them continues as usual.

```typescript
class TruncatedToolInput extends Error {}

const hasToolUse = message.content.some((b) => b.type === "tool_use");
if (message.stop_reason === "refusal") break;
if (hasToolUse && message.stop_reason === "end_turn") break;
if (hasToolUse && message.stop_reason !== "tool_use" && message.stop_reason !== "pause_turn") {
  throw new TruncatedToolInput(`tool input cut off by ${message.stop_reason}`);
}
if ((message.stop_reason as string) === "schema_enforcement_failed") {
  throw new TruncatedToolInput("output never matched the schema");
}
```